**Reading the instructions that members saved for Claude**

Members can give Claude standing instructions in two places: claude.ai has **Instructions for Claude**, and Cowork has **Global instructions**. To read both for the people who currently belong to an organization, call the Claude Compliance API, which reports them as `conversation_preferences` and `cowork_global_instructions` respectively. The call is scoped to a single organization, works for Claude Enterprise organizations alone, and has beta status. Its path is `GET /v1/compliance/organizations/{org_uuid}/user_preferences`.